A paralegal supporting a deal team learns that the colleague who took escalations has left, the closing checklist has moved to a new folder, and the team wants to review what happens when its messaging tool is unavailable.

These map to three groups in the practice profile that `/corporate-legal:customize` displays, in the corporate-legal plugin of Anthropic's claude-for-legal repository. People lists the deal team, the board secretary, the entity management owner and the escalation chain. Workflow holds matter workspaces (deal rooms), the closing checklist location and the VDR watcher cadence. Integrations records the status and fallbacks of Box, Intralinks, Datasite, CT Corp and Slack. The paralegal would update the escalation chain under People, change the checklist location under Workflow, and look at Slack's status and fallback under Integrations.